**Q: I've always ended my Messages API request with a partial assistant turn to steer the format. After switching to Claude Sonnet 5.5 I get a 400. Did I break something?**

The request is being rejected because of that final assistant turn. The technique, called assistant-message prefill, is accepted only on the legacy model Claude Haiku 4.5 (`claude-haiku-4-5`). Every current model returns a 400 when a request ends with an assistant message: Claude Opus 5.5, Claude Sonnet 5.5, Claude Fable 5.1 and Claude Haiku 5.5. Moving to the newer Haiku won't help, because Claude Haiku 5.5 refuses prefill too. Drop the trailing assistant message, and if the goal was JSON, use structured outputs (`output_config.format` with a JSON schema) or the tag-and-stop-sequence prompting techniques, which work on every model.